**`mcp-tunnel` Secret and `data/` directory as sensitive stores**

The `mcp-tunnel` Secret and the `data/` directory of an MCP tunnel install can each hold the private key of the certificate authority (CA) or of the server certificate. For that reason, Claude Enterprise treats possible exposure of either one as a compromise, just as it treats possible exposure of either private key directly. Proof of theft is not required: if exposure could have happened, the tunnel is shut down and replaced.